Will a long conversation that ran on Claude Mythos 5.1 or Claude Opus 5.5 keep its reasoning when it continues on Claude Mythos 5.2? It will, and the same goes for Claude Fable 5.2 as the destination. Both accept thinking blocks from those two models, from each other, and from Claude Sonnet 5.5, Claude Haiku 5.5, Claude Fable 5.1, Claude Opus 5, Claude Fable 5, Claude Mythos 5 and older Opus, Sonnet and Haiku models. The Claude API treats each such switch as an upgrade, with `input_transformations` equal to `[]`.